Clearing out the records of old agent runs takes a deliberate step: the developer has to delete them, since they persist until that happens. Consider someone who ran many test sessions while tuning an agent and now wants those records gone; deleting is how they are removed. The records are session transcripts in Claude Managed Agents, a beta feature whose sessions are stateful resources.